**Q: Pathways and protein interactions in ToolUniverse for Claude: what's available?**

Look at the research tools and APIs in the ToolUniverse integration, which comes as a desktop extension in the Claude Desktop App. STRING provides protein-protein interaction networks. For pathways, Reactome is a biological pathway database, and KEGG offers pathway and disease information. The same group includes InterPro, which covers protein families and domains, and OpenTargets, which supplies target-disease associations. Each one is a third-party resource. ToolUniverse serves only as the integration platform and doesn't take responsibility for their accuracy, completeness, or continued availability.